**Letting Anthropic renew an agent's MCP access token in time**

Anthropic renews the access tokens that Claude Managed Agents agents use for your MCP server, and it can do so ahead of expiry when your authorization server reports the token's lifetime. The place to report it is the `expires_in` field, which belongs in every successful token response. This applies when you exchange a workload authorization grant, the brief JWT that Anthropic signs to identify an agent and its organization. The feature is a beta that you request access to.